**Isn't connecting to Claude the only way to test an MCP server?**

I've been wiring my Python MCP server up to Claude every time I want to try a tool. I assumed that was required, but it's slow, and my server keeps growing.

**Answer:** It isn't required for checking basic functionality. The MCP Inspector, built into the Python MCP SDK, removes the need to wire your server up to Claude or to any other application for that kind of testing. You run `mcp dev mcp_server.py`, open the inspector in your browser and run tools directly, which makes development much faster and more focused. The inspector becomes essential as MCP servers get more complex. Note that `mcp dev` now starts inspector version 2, which needs Node.js 22.19 or later.